# What a token-counting request can contain

To count tokens with the Claude API, a developer supplies the conversation and the model name, in `messages` and `model`. Further settings are optional. A system prompt goes in `system`, tool definitions and tool use in `tools` and `tool_choice`, MCP servers in `mcp_servers`, and thinking, output and speed settings in `thinking`, `output_config` and `speed`. Caching and context handling use `cache_control`, `context_management` and `compaction`. A paused turn uses `resumption`, and the billed organization is declared in `billing_policy`. These are all body parameters of the beta `POST /v1/messages/count_tokens` endpoint.